Building a client-side replica of the model's token countdown is tempting, but it is not the advised approach on the Claude API. The client's count might differ from the one Claude tracks, and lowering `remaining` while resending full history makes a model such as claude-sonnet-5-6 finish too early. The better course is a generous allowance, with the model pacing itself against the server-side countdown. This guidance applies to task budgets, the beta feature (header `task-budgets-2026-03-13`) configured through `task_budget` in `output_config`.